Giving Claude more autonomy in Claude Code is the goal behind one part of Anthropic's advanced training, which puts it as being able to "hand Claude more rope without holding your breath." The means Anthropic names are permission modes and hooks, which it says enforce the user's rules deterministically. Within the "Claude Code: Advanced" workshop, this part is called "Guardrails you can trust."